**Fixing a Bundle `404` may reveal further errors**

A `404` about a Bundle from the Claude Tag API (beta, Claude Enterprise organizations only) doesn't prove that the rest of the request is correct. Any well-formed request whose valid Bundle ID points to a nonexistent Bundle, or to one owned by a different organization, gets that status regardless of other mistakes it holds. Debugging should begin with the `{bundle_id}` segment of the path, which has to be the `id` of one of the organization's own Bundles, a string starting with `capp_`.